**Recognizing a request from `mcp-registry/1.0`**

A web server that receives an HTTPS `GET` for `/.well-known/mcp-registry-auth` carrying `User-Agent: mcp-registry/1.0` and `Accept: text/plain` is seeing a request shaped like the official MCP Registry's domain check. The server has 10 seconds in total, because that limit covers the entire request from start to finish. The full URL has the form `https://<domain>/.well-known/mcp-registry-auth`. This fetch is the verification step of HTTP authentication, which a publisher triggers with `mcp-publisher login http`. The Registry is currently in preview.